A support team lead named Marcus has a habit when Claude in Slack tells him his request is queued: he opens a fresh thread and pastes the request again, hoping the copy goes faster. This time he also forgot to say which week of tickets he wanted summarized.

His habit works against him in Claude Tag, the Slack app that answers `@Claude` mentions. A new thread only queues a second session behind the first. When Claude posts "Still waiting for available capacity", the fix is to wait a few minutes. To add the missing date range, Marcus should @-mention Claude in the same thread where the queued request lives.

If Claude still hasn't started after several more minutes, he should pass the problem to his Claude admin, the person who manages the organization's Claude account at claude.ai. That is often not the Slack administrator.